`str_replace_based_edit_tool` is the name under which the text editor tool must be declared for Claude Opus 5.6, paired with the type `text_editor_20250728`. No other version of the text editor tool is accepted by that model. Code coming from Claude Opus 4.1 changes both the type and the name, and it also drops any logic built on the `undo_edit` command. The Python change looks like this:

```python
# Before
tools = [{"type": "text_editor_20250124", "name": "str_replace_editor"}]

# After
tools = [{"type": "text_editor_20250728", "name": "str_replace_based_edit_tool"}]
```